Devon, a freelance web developer, has written a TypeScript connector so an AI model can manage a client's event listings. Before handing it over, he wants proof that it compiles and that its tools respond.

Anthropic's mcp-builder skill, part of the anthropics/skills GitHub repository, gives the steps. The skill guides the building of MCP (Model Context Protocol) servers, which let LLMs use external services through tools. For TypeScript, Phase 3 says first to verify compilation:

```
npm run build
```

For v2 projects, those using `@modelcontextprotocol/server`, the next step is to run the self-check script from the skill's v2 TypeScript guide against the built server. That step is stated only for v2. Finally, the server is tested with MCP Inspector:

```
npx @modelcontextprotocol/inspector
```

The skill points to its language-specific guides for detailed testing approaches and quality checklists.